Tool outputs from Claude for Excel, PowerPoint, Word, or Outlook may be absent from an OpenTelemetry collector for two reasons: the administrator did not select the tool outputs category, or traces are off. Tool inputs depend only on selecting their own category. Spans also stop while traces are off, whereas log records for prompts, model calls, and tool calls go to `{your_url}/v1/logs`, limited to the selected content categories. These rules govern Claude for M365 collectors delivered by an administrator-managed settings document, like the one from Claude for Government.